A reliability engineer sees a suspected cause printed next to a breakdown and needs to know whether anyone at the machine has actually checked it. Two fields in the downtime record contract of Anthropic's claude-for-manufacturing plugin answer that. When `diagnosis_state` is `advisory`, the `daily-production-report` skill attributes the cause as proposed, never as established, because presenting it as the reason would assert something no one verified. The `technician_step` field explains why it is still advice. `pending` means the chain paused and is waiting for the technician, and `skipped` means no technician step happened, as in a test, a demo, or a record folded in straight away. For either value, the report says which one beside the cause, both in the report and on the dashboard.